**The `worktree.*` status line fields**

`worktree.*` is a group of fields in the JSON that Claude Code sends on stdin to a status line script, present only while the session is in a worktree session. `worktree.name` is the active worktree's name, and `worktree.path` is the absolute path to its directory. `worktree.branch` is its git branch, for example `"worktree-my-feature"`. `worktree.original_cwd` is the directory Claude was in before entering the worktree, and `worktree.original_branch` is the branch that was checked out before entering. Hook-based worktrees have neither `worktree.branch` nor `worktree.original_branch`.